**Q: Claude Code asked for permission on something I don't think needed a prompt. Can I flag that from the keyboard?**

Yes, when the prompt shows the `report unwanted prompt` hint. Press Ctrl+X R or Ctrl+X Ctrl+R, the default keys for the action `permissionPrompt:reportUnwanted`, to report the permission prompt as unwanted. Reporting doesn't answer it, and the prompt keeps waiting for your response.

The action needs Claude Code v2.1.335 or later, and the Ctrl+X Ctrl+R default needs v2.1.337 or later.

To choose your own shortcut in `~/.claude/keybindings.json`, put the binding in the `PermissionPrompt` context. Only letter keys are allowed, and the first key must include Ctrl or Alt.